Which Claude account will act as the tester decides how you reach the claude.ai page that previews the **Continue with Claude** dialog box (beta). Start on the OAuth app's **Settings** tab in the Claude Console and locate the connector under **Connectors**. For any account other than your Console one, take the link from the row's menu with **Copy test link** and open it as that account. If the tester is the Console account itself, click **Test sign-in** on the row.